To get preprocessed RNA and ATAC data into a single object with matching cells, the MultiVI workflow in Anthropic's bio-research plugin (scvi-tools skill) takes the intersection of both objects' `obs_names` once more after preprocessing and subsets each one to it. MultiVI is the joint RNA and ATAC-seq model that receives the result. The two matched AnnData objects are wrapped together by calling `md.MuData`.

```python
import mudata as md

common_cells = adata_rna.obs_names.intersection(adata_atac.obs_names)
adata_rna = adata_rna[common_cells].copy()
adata_atac = adata_atac[common_cells].copy()
mdata = md.MuData({"rna": adata_rna, "atac": adata_atac})
print(f"Combined multiome: {mdata.n_obs} cells")
```